**Q: Does the data-visualization skill in knowledge-work-plugins go beyond bars and lines? I need guidance for maps, process flows and networks.**

**A:** All three appear in the chart selection guide of this skill, which belongs to Anthropic's Data Analyst plugin. For geographic patterns, the best chart is a choropleth map, with a bubble map or a hex map as alternatives. For a flow or process, it recommends a Sankey diagram, and it offers a funnel chart when the process runs in sequential stages. For a relationship network, its first choice is a network graph, and the alternative is a chord diagram.